**How to deploy the Daytona webhook orchestrator from claude-quickstarts**

These steps bring up `daytona_webhook.py`, the app in anthropics/claude-quickstarts that starts one Daytona sandbox per managed-agent session. You need Python 3.11+, a Daytona API key, `jq` and the `ant` CLI 2.0 or later. Authenticate with `ant auth login` once, or export `ANTHROPIC_API_KEY`.

1. From `managed-agents/self-hosted-sandboxes/webhook-demo/`, create the resources. `ant apply` reads `agents/webhook-demo.md` and `environments/webhook-demo.yaml`, shows a plan, and after your approval creates the agent and the environment and records their IDs in `claude-lock.json`. All five webhook-started providers share this directory, so do this once.

```sh
ant apply .
jq -r '.resources["./environments/webhook-demo.yaml"].id' claude-lock.json
```

2. The second command prints the `env_...` ID. In the Console, open Environments, select that environment, go to Keys and mint a key.

3. Install and start the orchestrator. `standardwebhooks` backs `client.beta.webhooks.unwrap()` and is needed only on this host.

```sh
cd daytona
pip install fastapi uvicorn daytona-sdk standardwebhooks 'anthropic>=2.0.0,<3'

export DAYTONA_API_KEY=... DAYTONA_API_URL=...
export ANTHROPIC_ENVIRONMENT_ID=env_... ANTHROPIC_ENVIRONMENT_KEY=sk-ant-oat...
export ANTHROPIC_WEBHOOK_SECRET=placeholder

uvicorn daytona_webhook:app --host 0.0.0.0 --port 8080
```

4. Host the app somewhere that can serve HTTPS and reach the Daytona API, such as Fly, Render or a VM behind a tunnel.

5. In the Console, under Manage -> Webhooks, register the app's URL for the event `session.status_run_started`. Use the same workspace as the environment.

6. Replace the placeholder by exporting the issued `whsec_...` secret as `ANTHROPIC_WEBHOOK_SECRET`, then restart the app.